# How the Claude Compliance API records changes to RBAC custom roles

The Claude Compliance API exposes an activity feed at `GET /v1/compliance/activities`, where each entry has a `type` and fields specific to that type. Three types describe edits to an RBAC (role-based access control) custom role or the loss of one, and each answers a different question.

**Was the role edited?** An `rbac_role_updated` entry means that an admin updated a custom role. Beyond the common fields (`actor`, `id`, `created_at`, `organization_id`, `organization_uuid`), it carries only `role_id`, the tagged ID of the role that was updated.

**Did someone lose the role?** When an admin takes a custom role away from a principal, meaning the party that held it, the feed gains an `rbac_role_unassigned` entry. Its `principal_id` and `principal_type` identify that party, and `role_id` identifies the role.

**Did the role lose a permission?** The type `rbac_role_permission_removed` covers this case with four fields:

| Field | Content |
|---|---|
| `role_id` | The custom role concerned |
| `action` | The action that was permitted on the resource |
| `resource_id` | The resource concerned |
| `resource_type` | The type of resource the permission applied to |

Permission removals are counted by what the request asked for. A request that names three permissions produces three activities, even if the role already lacked one of them. Because of this rule, retrying a removal request still leaves a complete audit record. It also limits what a reader can conclude: an `rbac_role_permission_removed` entry shows that the removal was requested for that role, and it is not proof that the role held the permission beforehand. The sibling type `rbac_role_permission_added` follows the mirror rule and includes permissions that the role already had.